A product designer at a three-person startup handles everything herself, from rough early ideas to the exact measurements that engineers build from. She wants to know whether Claude has an add-on made for her kind of work, one that covers both the beginning and the end of a project.

The Claude Marketplace on claude.com lists a plugin called Design. According to its listing, the plugin is meant to accelerate design workflows, and the listing describes the range as "From exploration to pixel-perfect specs." That span matches her situation, since she works at the exploratory stage and also produces the final specifications. She can find the plugin at https://claude.com/marketplace/plugins/design, where the listing has an "Add to Claude" link that opens in a new tab.